Signal fades often at the far end of an orchard, where growers ask a Python app about spraying schedules and read Claude's reply as it streams. When the link cuts out mid-answer, the app shows a traceback, although it has both an `except anthropic.APIStatusError` branch and an `except anthropic.APIConnectionError` branch.

A dropped connection during a Claude API stream is its own kind of failure. No error event arrives, so code that checks for error events has nothing to inspect. The connection branch, which covers errors with no response such as a network failure or a timeout, might not catch this error either.

The developer should look up the type that does catch a mid-stream drop in Anthropic's SDK error types reference and add a branch for it. To continue the interrupted response afterward, the guidance on error recovery for streams applies.